Debugging a session from last month can raise the question of what its sandbox settings looked like on that day. In Claude Managed Agents (beta), those settings belong to the environment, a resource that stays in place until it is archived or deleted but is not versioned. For a team that edits it frequently, the answer has to come from a change log that the team writes itself and matches against its sessions.